**I enabled `web_search` and `web_fetch` on my Claude Managed Agents agent, yet nothing comes back. The environment uses `limited` networking, which I thought only restricted the sandbox. What am I missing?**

`limited` networking applies to the web tools too. In that mode, `web_search` and `web_fetch` reach only the hosts in `allowed_hosts`. With no hosts listed, they return no page or search result, even though both are enabled on the agent.

The fix is to list the sites your job reads in `allowed_hosts`. Keep in mind that a listed host is also open to the sandbox, so adding it grants access beyond the two web tools. If you can't name the sites in advance, the other mode is `unrestricted`, which gives the whole sandbox full egress. Under that mode, keep secrets and sensitive files out of the sandbox.